A game studio tests its level-design assistant in a contractor's account, then replays the saved Claude Haiku 5.5 conversations in its own. The requests go through, but the earlier reasoning isn't used.

This is an account tie under preserved thinking. Thinking blocks, the reasoning returned with earlier turns, work only in the producing account or a linked one when they come from these models:

- Claude Fable 5.2
- Claude Mythos 5.2
- Claude Opus 5.6
- Claude Sonnet 5.6
- Claude Sonnet 5.5
- Claude Haiku 5.5

In any other account, the API drops those blocks, doesn't bill them and doesn't fail the request because of the drop. What counts as the account depends on the platform. The studio should keep sending the full history and can read `input_transformations` in the response to see which blocks were dropped or let through.